**Reusing results from an earlier query**

An internal FAQ app saves the passages it retrieved for a popular question, and the same question arrives again. Since the passages are already stored, the app has no need to have a tool fetch them at runtime; the same holds for output from a third-party search service or your own index queried beforehand. In the Claude Messages API, the app puts them straight into the user message as top-level `search_result` blocks. Reserve a custom tool that returns search results for cases where retrieval should happen during the conversation.